**When to re-issue the request instead of returning an error result**

Bad tool input under the Claude API's `eager_input_streaming` flag is normally reported back to Claude in a `tool_result` with `is_error` set to true. Sending the request again is the right recovery when that route is closed, namely when the SDK threw on unparseable JSON while the `tool_use` block was unfinished. The Python SDK's stream and the Python and TypeScript tool runners (beta) fail at that point, leaving the client without the identifier a result needs, the `tool_use_id`.